Before merging a feature branch, Ji-ho Flores usually checks a handful of project health figures: whether the quality gate passes, which issues are open, how much code is tested, and whether any dependency carries risk. Leaving the terminal to look them up breaks their concentration. The SonarQube plugin, made by SonarSource for Claude, provides slash commands for this. They give on-demand access to quality gate status, open issues, coverage, duplication metrics and dependency risks without leaving the terminal. Once the plugin is set up against the team's SonarQube instance, Ji-ho can check the gate with one command:

```
/sonarqube:quality-gate
```

The other figures are reachable the same way, through the plugin's slash commands, while Ji-ho stays in the same session with Claude.